Readiness for exchanging Google identity tokens for Claude API access tokens can be tested with three questions. Does the workload run in a Google Cloud project on Cloud Run, Cloud Functions, App Engine, Compute Engine or GKE (Google Kubernetes Engine)? Is its attached identity a user-managed Google service account, rather than the Compute Engine default one? Can you create service accounts, federation issuers and federation rules for the Anthropic organization in the Claude Console? A yes to each covers these prerequisites of Workload Identity Federation.